**Choosing a flag for a post-closing task**

Each post-closing job has its own flag. Setting up a phased workplan and consent tracker from the purchase agreement calls for `--init`. Bringing in a contract list, from a repository or as an upload, so that it is tiered and classified uses `--contracts`. A status report comes from `--report`. Changes entered by hand or parsed out of an uploaded status document go through `--update`, and data leaves as CSV or a table with `--export`.

```
--init | --contracts | --report | --update | --export
```

These five flags select the modes of `integration-management`, a skill in the corporate-legal plugin of Anthropic's claude-for-legal repository.